**Automatic installs from a public repository**

Lucía manages computers for an architecture practice. She wants everyone to receive the plugins from a public GitHub repository without clicking anything, and her draft configuration points at the `main` branch.

That draft lacks a pin. In Claude Desktop on 3P, the third-party deployment, an `allowedPluginMarketplaces` entry (since 1.17377.1) whose `installationPreference` is `auto_install` or `required` must be pinned when it is on a public host. A pin is a full commit SHA in `ref`, or `manifestSha256` when `source` is `url`.

```json
{
  "source": "github",
  "repo": "example-org/design-plugins",
  "ref": "<full commit SHA>",
  "installationPreference": "auto_install"
}
```

There are two exceptions. Private repositories fetched with a credential need no pin, and neither do four marketplaces that Anthropic curates, when used with no `ref`.